An island-hopping ferry planner built on the Claude API shows the model a running clock and asks it to finish promptly. One afternoon a call stalls, and the task hangs long past the limit written in the prompt.

The clock is a signal, a count Claude can see and pace itself to. A task budget and a last-call message are signals too. Nothing enforces any of them, so a signal alone doesn't hold when a call stalls.

What the planner lacks is a stop, a limit enforced from outside the model. For seconds, that is a task timeout in the application's code. The other stops are a code-enforced cap on calls per task and `max_tokens`, which the API enforces on one response. The developer keeps the clock, adds a timeout above what healthy tasks need, and checks the eval, since a stop that fires costs an answer.